**How do I disable a Claude API key from the terminal?**

I'm fairly new to this and mostly use curl. What would the full command look like, and do I need to send any JSON?

You don't need a JSON body. The Claude API's beta Disable API Key endpoint takes an empty POST, with the key's ID in the URL:

```bash
curl https://api.anthropic.com/v1/organizations/api_keys/$API_KEY_ID/disable \
    -X POST \
    -H 'Content-Length: 0' \
    -H 'anthropic-version: 2026-10-21' \
    -H "Authorization: Bearer $ANTHROPIC_API_KEY"
```

The two variables do different jobs. `$API_KEY_ID` is the ID of the key you want to turn off. `$ANTHROPIC_API_KEY` is the credential that authorizes the call, sent as a Bearer token. The `Content-Length: 0` header marks the request body as empty.